The admin role gates two of the three credentials for the Admin API, Claude Platform's organization management interface. Only organization members who hold it can provision a Console Admin API key, and a user needs it to obtain an access token with the `org:admin` scope. The third credential works differently. A personal key or service account key scoped to the organization has the permissions of the account it is linked to.